A client that watches a Claude Managed Agents session for filtered web access will see it from one web tool only. Search results that fall outside the domain list of `web_search` simply do not appear, with no error raised. A fetch that falls outside the list of `web_fetch` fails visibly, returning an error result to the agent. To detect it, look for `is_error: true` on `agent.tool_result` together with content naming `url_not_allowed`.